Logged in over SSH and sitting in her home folder, a bakery chain's developer wants to know why Claude couldn't read the ingredient-cost sheet a few minutes earlier. The chain runs its Claude Enterprise MCP tunnel with Docker Compose, so her first move is to change into the install's deployment directory. Diagnostic commands for a Compose install run there unless a step says otherwise.

From that directory, she reads the last 15 minutes of both logs:

```bash
docker compose logs --since 15m tunnel-client
docker compose logs --since 15m mcp-proxy
```

The `tunnel-client` log belongs to the component that connects to Anthropic. The `mcp-proxy` log records TLS handshake failures and the routing of requests to the cost-sheet MCP server. If the tunnel is a research preview one in claude.ai, this procedure applies only on release 3.0.0 or later.